Next year's budget at a video game publisher lists training Claude on voice actor contracts as a single expense in January. The developer who maintains the contract summary tool is asked whether attorney review time can be dropped from February onward.

She should keep some of it. Fine-tuning, which retrains Claude on a curated set of documents and corrected summaries, is not a one-time process. It works as a continuous feedback loop. Claude goes on generating summaries, reviewers spot the ones where it underperformed, and those cases are added as new examples that refine its capabilities further. Over time, the loop yields a model that is highly specialized for the publisher's legal summarization tasks.

The plan thus needs recurring time for catching weak summaries, correcting them and training again. Those runs happen on Amazon Bedrock, which is currently the only platform that offers fine-tuning for Claude.